HTTP parsers usually strip whitespace from both ends of a header value, so an argument like `" padded "` could lose its outer spaces if sent raw. A Model Context Protocol (MCP) client on Streamable HTTP preserves them by sending the value in Base64:

```text
Mcp-Param-Text: =?base64?IHBhZGRlZCA=?=
```

Encoding is mandatory whenever the first or last character is a space (0x20) or horizontal tab (0x09). This is the whitespace handling rule for `Mcp-Param-{Name}` headers, which mirror tool arguments, in SEP-2243 (created 2026-02-04, Final, preserved as a historical record of the design as accepted).